A weekend project that drafts captions for a dog-walking business fails twice in one month. First the Claude API answers 404. Later it answers 401, after the code, secret included, was pasted into a public forum.

The two status codes point to two different slips. A 404 (`not_found_error`) follows a typo in the model ID. A valid ID looks like this:

```json
"model": "claude-opus-5-6"
```

A 401 (`authentication_error`) can follow from an API key written directly into code, where it can leak. The key belongs in an environment variable, `ANTHROPIC_API_KEY`, and out of the source files. Neither error is retryable, so resending the same request does not help: the developer corrects the model string for the 404 and moves the credential out of the code to avoid the 401.